Mei, a platform engineer, has written hooks and a rule for the Read tool to keep Claude away from certain paths. When her team adopts Claude Duet for Mac, she plans to reuse that work to control which apps Claude operates and which directories it searches.

That approach doesn't carry over. Using hooks to restrict computer use or folders in Claude Duet for Mac isn't supported, and rules for other tools, such as Read, don't apply to either feature. Computer use (beta, off by default) lets Claude see, click, and type in allowed apps. Folders let Claude search and read files in added folders.

On Team and Enterprise plans, the organization's Computer use setting for Claude Desktop covers both features. Mei can also set `computerUseEnabled` to `false` in an enforced configuration profile for `com.anthropic.aibo.macOS`, which turns computer use off but not folders.